System prompt space is tight in a recipe platform's agent, which converts thousands of reader submissions into a standard format on Claude Fable 5.1. The agent keeps quitting early, and the developer can afford only a modest addition.

Two system prompt blocks work together against early stopping. The first is an autonomy block, beginning "You are operating autonomously." It tells the model not to ask about work that was already requested and to carry out any next steps it has stated. The second, headed `# Delivering work`, defines the user's request as the scope of the deliverable.

The recommendation is to apply both. When prompt length has to be limited, the autonomy block is the one to keep, because by itself it retains most of the effect. The recipe developer adds it now and can add the scope block once room frees up.